**Q: Our ElevenLabs agent opens with a greeting that nobody likes. I believe I can change that, and the voice too, straight from Claude. Is that correct?**

That's correct. The ElevenLabs plugin for Claude, which links Claude to your ElevenLabs workspace, lets you edit an ElevenAgents voice or chat agent from the chat. Its marketplace listing names four things that you can update: prompts, voices, languages and first messages. The opening greeting corresponds to the first message, and the voice is a second item on that list, so both of your changes are covered. The agent's prompt and its language can be updated from the chat as well. You need to sign in with ElevenLabs to get started.